Priya runs observability for a logistics company, and one morning her dashboards show a two-hour gap in Claude Code usage metrics. Her collector had been down for maintenance during that window. No developer reported an error, and she expected the missing data to arrive once the collector came back.

It won't arrive. The Claude apps gateway relays OTLP telemetry to the destinations configured under `telemetry.forward_to` in `gateway.yaml`, and it doesn't buffer, retry, or store that telemetry. An export that fails to reach a destination is dropped. The silence from developers is also expected, because the exporting client receives a success response whether or not delivery worked.

The evidence of the outage is in the gateway's own logs, since the gateway logs a warning when a destination fails. Priya should look for that warning on the gateway server, because client responses won't reveal a failing collector.